`defer_loading: true` marks an entry in the Claude API `tools` array as deferred, and it should not be set on every tool. A request in which all tools are deferred can get a 400 error. If a conversation may ever use tools, its first request should declare at least one non-deferred tool. The first request matters on models with preserved thinking, such as Claude Fable 5.2, where thinking signatures record the tool set and a regular tool must never be appended later.